**Radar categories in `quickdesign meta radar`**

`quickdesign meta radar`, the QuickDesign CLI command that grades Meta ad creatives, sorts them into four categories. The QuickDesign skill pairs each one with a recommendation. A `winner` has a high grade and meaningful spend, so its budget should be scaled. A `high_potential` creative has a high grade but low spend and should get more budget as a test. An `iteration_candidate` shows middling metrics and calls for a new hook or visual. An `underperformer` has a low grade and should be paused or killed, with budget reallocated.